Connecting a plugin to GitHub takes two settings in the `code-quality` example from Anthropic's create-cowork-plugin skill, part of the cowork-plugin-management plugin in the knowledge-work-plugins repository. One gives the connection type as HTTP and the other gives the server address:

```json
"github": {
  "type": "http",
  "url": "https://api.githubcopilot.com/mcp/"
}
```

This `github` entry is nested inside an `mcpServers` object, and that object is the content of the plugin's `.mcp.json` file.